**Our Claude API prototype has never served a real user, so there are no usage numbers to study. Is reading the code enough to know that prompt caching works?**

No. Caching is verified from the usage that responses report, not from code review. With no history to read, generate the evidence yourself using a cache probe. That is a throwaway script which takes one representative request, sends it twice without changing a byte, and inspects the usage on each response. The number to watch is `cache_read_input_tokens` on the second response. Zero means nothing was read from the cache, and the script should exit non-zero. Both calls spend real tokens and may execute your project's tools, so get approval before running it and use a scratch environment if those tools mutate state.